**Q: What can the Astravue App for Claude create, and what are the exact tool names?**

Tool names in the Astravue App's Claude marketplace listing start with the prefix `astravue_`. The creation tools include these eleven:

```
astravue_create_task
astravue_create_subtask
astravue_create_personal_task
astravue_create_project
astravue_create_space
astravue_create_tag
astravue_create_task_status
astravue_create_checklist_item
astravue_create_filter
astravue_create_custom_field
astravue_create_custom_field_option
```

Three of them deal with kinds of task: a task, a subtask and a personal task. Projects and spaces each have their own tool, as do tags, task statuses, checklist items and filters. Custom fields get two, one for the field and a separate one for a field option.